**Who can hand multi-step tasks to Claude**

Subscribers on Pro, Max, Ultra, Team, or Enterprise are the people who can describe an outcome and have Claude carry out the multi-step work for them. An account without one of those five paid plans doesn't have the feature, and a user who has one also needs an active internet connection for the whole length of the session. Those two conditions, a paid plan and connectivity, are the basic requirements of Claude Cowork.